If both the `/usage` and `/cost` reports of the Usage and Cost Analytics API reflect nothing but usage credits, that is the expected behavior on a seat-based plan. The same kind of organization, whatever its plan, also has no way to divide reports by service tier, workspace or API key, so an auditor cannot read the batch share or attribute spend to a key or workspace. These limits apply to a Claude Enterprise organization.